**Crate name for Claude in Rust? And is it blocking or async?**

The crate is called `anthropic`, and it's async. Add it from your project directory:

```bash
cargo add anthropic
```

This is the Anthropic Rust SDK, which gives Rust applications access to the Claude API. Calls are awaited, as in `client.messages().create(params).await?`, and the install also includes the Tokio runtime. Every request and every response has a type: you describe a request with `MessageCreateParams`, and what comes back is a typed message with methods such as `text()` and fields such as `content`. The SDK needs Rust 1.94.1 or later. It is in beta, so minor releases before version 1.0 can include breaking changes.